**How do the AWS managed policies for Claude Platform on AWS restrict `sts:GetWebIdentityToken`? I'd like my custom policy to match.**

`AnthropicFullAccess`, `AnthropicLimitedAccess` and `AnthropicReadOnlyAccess` allow the action only when the Claude Platform on AWS gateway makes the call and names one of Anthropic's two audiences. This statement does the same:

```json
{
  "Effect": "Allow",
  "Action": "sts:GetWebIdentityToken",
  "Resource": "*",
  "Condition": {
    "ForAnyValue:StringEquals": {
      "sts:IdentityTokenAudience": [
        "https://api.anthropic.com",
        "https://platform.claude.com"
      ]
    },
    "StringEquals": {
      "aws:CalledViaLast": "aws-external-anthropic.amazonaws.com"
    }
  }
}
```

The resource stays `"*"`, and the conditions do the limiting. `sts:IdentityTokenAudience` restricts the token's audience to the two Anthropic URLs, while `aws:CalledViaLast` ties the call to the gateway. Your policy must also grant `sts:TagGetWebIdentityToken`, the second STS action that every caller needs.